# Questions about customer credentials that stop working in Linked billing

Linked billing, in the Claude Platform OAuth beta, can give you a per-customer OAuth access token that bills only that customer, renewed with a refresh token at `auth.claude.com`.

**Does every linked customer have such a token?**
No. A customer whose approval covered only the deprecated scope has no access token of their own.

**A customer's organization was suspended. Should we delete the tokens and unlink?**
Do neither. Refreshes return `invalid_grant` during the suspension, so stop sending them, but the same refresh token becomes usable when the suspension ends. The error doesn't reveal a suspension; ask Anthropic support, or your Anthropic account team if you have one.

**We archived our operator service account and refreshes now fail. Will retries clear it?**
They won't. The operator service account is the account your back end can use to bill linked customers. Once it is changed or archived, each refresh of a working token returns `unauthorized_client`, however many times you send it.

**A worker read a stale record and sent a refresh token that was replaced two minutes earlier. How bad is that?**
It ends the connection, the record linking the customer's Claude organization to your user profile. Any replaced refresh token arriving more than 30 seconds after its replacement gets `invalid_grant` and causes every token to be revoked. The customer then shows as **Unlinked**, and nothing can bill them until they go through linking again.

**So does `invalid_grant` always mean relinking?**
No. The stale token and the suspension produce the same error with different consequences: the first requires a new link, while the second requires keeping the link and the token.